A developer at a translation agency builds a dashboard of claude.ai usage by client. After a project was upgraded, she dropped its old ID from the dashboard, and now that client's totals look lower than expected. Translators are still continuing conversations they began weeks earlier.

An upgrade archives the classic project and creates an upgraded project in the new projects experience with its own ID. New work runs in the upgraded project, but older chats and sessions stay where they were: usage from chats and sessions that started before the upgrade still counts under the classic project and its tags.

Her dashboard should keep both IDs for that client. The classic project's tags should stay in place too, since they label the usage from those earlier chats. The project tag endpoints (beta) accept either ID, so she can manage tags on both projects.